**Just prototyping with MCP tunnels. Can I skip the CA certificate step for now and add it later?**

You can create the tunnel without one, but you can't use it. MCP tunnels on Claude Platform (research preview) route traffic to MCP servers in your private network through a proxy that you run. Anthropic verifies the inner TLS connection to that proxy against the CA certificates registered on the tunnel.

With no active certificate, two things follow. The tunnel cannot accept connections, and it is left out of the agent MCP server picker in the Claude Console. Register one in the **Certificates** section of the tunnel's detail page, or use programmatic access, in which your tunnel stack generates and registers the CA certificate automatically.